**Finding the actual reason in a `doctor` message with many causes**

One failure message for Claude Code's self-hosted Agent Proxy names several possible causes before it states the reason that applies. Skip that list and choose your fix from whatever comes after `deleted or different environment:`. This reading rule is for the case where you run `claude self-hosted-agent-proxy doctor` and its `API:` line says `refused to trade the agent proxy key`.